**Building test fixtures for Claude sign-in: one verified user, one with `"email_verified": false`. Does that cover it?**

Your second fixture models a token that is never issued. With signing in with Claude (a Beta Service), `email_verified` is either `true` or left out of the ID token, and `false` doesn't occur. Build the unverified fixture by removing the claim, then assert that at sign-in your app treats the address as unverified. In Python, where `claims` holds the validated ID token's claims:

```python
verified = claims.get("email_verified") is True
```

The claim needs the `email` scope. An ID token from a refresh omits `email_verified` altogether, so its absence there says nothing about whether the address is verified.